# Troubleshooting: `null` or unknown IDs in the legacy Messages usage report

This entry applies to the Claude API endpoint `GET /v1/organizations/usage_report/messages`, part of the legacy Usage and Cost API.

**Symptom: `model`, `api_key_id` or `workspace_id` is `null` in every item.**
Check `group_by[]`. A dimension field is `null` unless the report is grouped by it. The parameter accepts any subset of nine options: `account_id`, `api_key_id`, `context_window`, `inference_geo`, `model`, `service_account_id`, `service_tier`, `speed` and `workspace_id`. After one or more are added, the `results` list of a time bucket may contain several items, so code that reads only the first item can miss usage.

**Symptom: the report is grouped by API key, but some items have `api_key_id: null`.**
Those requests did not use an API key. Usage in the Claude Console is one example, and usage from most Claude Managed Agents sessions is another.

**Symptom: the report is grouped by workspace, but `workspace_id` is `null` for some usage.**
That usage belongs to the default workspace, which is reported as `null`.

**Symptom: the report is grouped by account, but `account_id` is `null`.**
No user account made those requests.

**Symptom: the report is grouped by service account, but `service_account_id` is `null`.**
No service account made those requests.

**Symptom: a `service_account_id` appears in the report but not in the Service Accounts endpoints.**
The ID can belong to an Anthropic-managed service account, such as one that runs Claude Managed Agents sessions. The Service Accounts endpoints do not return these accounts, so a lookup that finds nothing does not mean that the ID is wrong.